**A custom `find` call ends up in the browser handler**

Suppose a request to Claude defines a custom inventory tool called `find` and also enables browser use through `browser_toolset_20260801`, which has a `find` member of its own. A dispatcher that compares only `name` can't tell the two apart and may hand an inventory lookup to the browser automation, or the reverse. Browser member calls carry `"toolset_name": "browser"`, which supplies the missing distinction. Routing on `toolset_name` and `name` as a pair sends each call to the right code.